**Commit `a97b9a2` in anthropics/claude-cookbooks**

Commit `a97b9a2` of anthropics/claude-cookbooks holds the last version of the Sentry × Claude Managed Agents code that lived in that repository, under `managed_agents/sentry`. The example has since moved to anthropics/claude-quickstarts, so this commit is the place to see the code as it last stood in the cookbooks repository. It can be browsed at the full-hash URL:

```
https://github.com/anthropics/claude-cookbooks/tree/a97b9a2dc300635f0c26b5e05d0b54bbe0279ee5/managed_agents/sentry
```